To register a KMS key for an organization that uses Claude through Google Cloud (Anthropic managed), the POST goes to a project-scoped Google URL rather than to `api.anthropic.com`. Set `ANTHROPIC_GOOGLE_CLOUD_PROJECT` to your project and send the JSON body to `https://claude.googleapis.com/v1/projects/$ANTHROPIC_GOOGLE_CLOUD_PROJECT/locations/global/claudeOrganization/invoke/v1/organizations/external_keys`. That address is the Google Cloud form of the Create External Key operation, which returns an external key config owned by the organization.